Many cost-saving ideas apply to a Claude API workload in principle, yet only a few deserve testing. An idea whose maximum saving is a sliver of the bill gets dropped. So does one whose saving would be smaller than the model runs and effort required to prove that it works. What survives both checks is given an eval cycle, a measured trial against the project's eval. A developer should expect the majority of candidate levers to fall out at this point for any single application.